# How to run the Multi-Agent Research System demo for the first time

The Multi-Agent Research System is a Python demo for the Claude Agent SDK, found as `research-agent` in the `anthropics/claude-agent-sdk-demos` repository. You give it any topic, and it coordinates specialized subagents (helper agents that each handle one part of the job) to produce a comprehensive PDF report with data visualizations.

**Step 1: Install, set the key and launch.** Three commands cover the setup:

```bash
# Install dependencies
uv sync

# Set your API key
export ANTHROPIC_API_KEY="your-api-key"

# Run the agent
uv run python research_agent/agent.py
```

Replace the placeholder `your-api-key` with your own key before you start the agent.

**Step 2: Make a request.** A good first prompt is "Research quantum computing developments in 2025". The demo takes two styles of input. One is an ordinary sentence, such as "What are current trends in renewable energy?" The other is a slash command followed by an argument, such as `/competitive-analysis Tesla` or `/market-trends artificial intelligence`.

**Step 3: Collect the report.** Look in `files/reports/` for the finished document. The subagent that builds it is the Report Writer, which creates PDF reports with embedded visuals. It works with five tools: `Skill`, `Write`, `Glob`, `Read` and `Bash`.